Domain highlighting and suspicious-URI warnings are two client recommendations for URL mode elicitation, the Model Context Protocol (MCP) feature in which a server directs a user to an external URL. The 2026-07-28 specification says that clients SHOULD highlight the domain of the URL to mitigate subdomain spoofing. Clients also SHOULD have warnings for ambiguous or suspicious URIs, such as those containing Punycode. Both measures help prevent users from unknowingly clicking malicious links.